**I handle several clients, and my worry is one client's files bleeding into another's work. What stops that in the corporate-legal plugin?**

A flag named `Cross-matter context:` in the practice-level CLAUDE.md, the plugin's practice profile, controls this. Its default value is `off`. While it is off, the matter-workspace skill in Anthropic's claude-for-legal repository instructs that a skill working in matter A "never reads" files in `matters/B/` for any other `B`. Each matter has its own folder under `matters/`, so a skill working in `acme-msa-2026` is told to stay out of `zenith-renewal` and every other matter folder. The skill calls this rule the confidentiality guarantee that the setting exists to provide.